**In my test runs, Claude's batch results came back in the order I submitted them. Can my Go code count on that?**

No. The Claude Message Batches API, which processes Messages API requests asynchronously, returns results in any order, so a run that happened to line up proves nothing about the next one. Matching by position is a bug that can attach a response to the wrong input.

Give every `anthropic.MessageBatchNewParamsRequest` a `CustomID` when you build the batch, for example `CustomID: "request-1"`. Each result carries that value back in `result.CustomID`, and that is the key to look up:

```go
for stream.Next() {
    result := stream.Current()
    input := inputsByID[result.CustomID] // your own map, filled when the batch was built
    fmt.Println(result.CustomID, input)
}
```

Here `stream` is the value returned by `client.Messages.Batches.ResultsStreaming` in the Go SDK.